A marketing manager has a pricing memo written with Claude and no idea which colleague could judge it. Scrolling through the company directory gets him nowhere.

The "phone a friend" prompt in Claude Academy's discernment toolkit handles this. It tells Claude to go one step at a time and wait for his answer before moving on:

1. Check whether his email is connected, and give connection instructions if it isn't.
2. Ask for the work as an upload, pasted text or a link.
3. State in one line what it covers and what expertise judging it takes.
4. Search his email for people with that expertise.
5. Suggest 2–4 reviewers, each with a one-line reason and a short message he could send.

The prompt also sets limits: Claude is not to guess at names, contact anyone, or quote his emails in the suggested notes. He reaches out himself.